The `verifier` sub-agent is a component that participants can add in the Account Intelligence breakout of Anthropic's agent-sdk-workshop, where the main agent writes pre-renewal briefings for account executives. In this experiment, `verifier` fact-checks claims against the account's interaction history before they go into the briefing. The question to explore is whether it catches anything the main agent got wrong.